Async Python functions are the form your tools take under programmatic tool calling, the Claude API feature that lets Claude call tools from a code execution container. This applies to any tool whose `allowed_callers` includes a code execution caller such as `code_execution_20260120`. Claude's code can `await` such a function at the top level of the script, and it can pass several calls to `asyncio.gather` so they run in parallel. The feature requires code execution tool version `code_execution_20260120` or later.

```python
west, east = await asyncio.gather(
    query_database({"sql": "<sql>"}),
    query_database({"sql": "<sql>"}),
)
```